**Q: Fastest way to talk to the merchant agent on the Agent SDK from a terminal?**

Run the console that ships with `merchant_agent_sdk` in Anthropic's commerce-agents repository. Without arguments it opens a chat with the mock store; with `--once` and a message it runs a single turn:

```bash
python merchant-agent/runtime-agent-sdk/main.py                        # chat with the mock store
python merchant-agent/runtime-agent-sdk/main.py --once "how did last week go"
```

The console prints four things: the agent's reply, each presentation payload (the data a host would render as UI) as JSON, the tools that were called, and the cost. You need credentials first, either `ANTHROPIC_API_KEY` or an already authenticated Claude Code installation.